A support-chat vendor built on Claude has a retail customer with its own Amazon S3 bucket. The retailer's engineer plans a nightly script to find transcripts that were encrypted under the wrong key or written over an existing name.

With an Enterprise Frontier Safeguards (EFS) customer-held bucket, the transcripts role's policy sets both rules at write time. Its `TranscriptsWritesNamingTheKey` statement allows `s3:PutObject` under `transcripts/` on these conditions:

```yaml
Condition:
  StringEquals:
    aws:SourceIdentity: anthropic-efs-transcripts
    s3:x-amz-server-side-encryption: aws:kms
    s3:x-amz-server-side-encryption-aws-kms-key-id: {"Fn::GetAtt": [RetentionKey, Arn]}
  "Null":
    s3:if-none-match: "false"
```

A write must ask for SSE-KMS, which is server-side encryption with an AWS KMS key. It must name the CloudFormation stack's key, `RetentionKey`, by its full ARN, so every transcript is encrypted under that key. The write also has to carry `If-None-Match`, and S3 then refuses it if the name is already taken.